A developer on a Mac starts an ordinary Docker container to try an automated reviewer. She wants to know whether that container will do, and what stops the agents' commands from reaching the internet or her API key.

The pull request review crew in anthropics/claude-quickstarts confines execution with `bubblewrap`, which is installed from the package manager. Every command that an agent runs, and every test that the crew's code runs, goes inside it, with no network and no key.

Her ordinary container won't do. Bubblewrap has to be able to make user namespaces, and Docker's default profile blocks them. On a Mac she has two options: a Linux virtual machine, or a container in which bubblewrap can make user namespaces. The sandbox has a limit too, because commands can still read files that her user can read.